**Moved from Claude Sonnet 4.6 to 5.6, zero errors, yet thinking blocks are showing up in responses. I never turned thinking on. Is this a bug?**

No, it's a changed default. On Claude Sonnet 4.6, a Messages API request with no `thinking` field (`Thinking` in C# and Go) runs without thinking. Claude Sonnet 4.5, Claude Sonnet 4 and Claude Haiku 4.5 behave the same way. Claude Sonnet 5.6 treats the missing field differently: it runs the request with thinking and returns no error, so nothing alerts you to the change.

You can't restore the old behavior, because thinking can't be disabled on Claude Sonnet 5.6. Thinking takes time and uses output tokens, so set effort to `low` in `output_config`, raise `max_tokens`, and read content blocks by their `type`.